**How prompt caching shortens the wait for the first token on the Claude API**

Time to first token (TTFT) is the interval between sending a request and receiving the start of the model's response. Prompt caching acts on this interval. When a call reads from the cache, the cached prefix, meaning the opening stretch of the prompt that was processed earlier, is not processed again. TTFT therefore falls on every call that reads it.

The size of the gain depends on how much of the prompt is cached. A long prompt with a large cached portion can save a lot of time. A short prompt can save so little that measurement cannot detect it, even where the saving in cost is large. Cost and latency are separate results, and one does not imply the other. If the measured seconds stay where they were, caching is not a latency lever for that workload, and the question of keeping it is decided on cost.

Because the cache covers a prefix, the order of the prompt matters. Static content belongs at the front, and anything that varies goes after it. Moving content around produces a different prompt, so the new order should be run through an eval, the test set that scores the application's output quality, before it is adopted.

Caching has a limit. It spares the model from re-reading the prefix, but it does not shrink what the client sends. Each call still uploads the whole conversation, and the API handles all of it again before the model begins. That remaining part of the wait is the target of a different feature, message threads.